**Am I right that Copy Any Design needs a separate WeInc account, but that signing up doesn't cost anything?**

You are right on both counts. The Copy Any Design plugin in the Claude marketplace needs a WeInc account. If you don't have one yet, you can create it for free at the point when Claude asks you to sign in, so there is no need to register in advance. Making a copied design and publishing it on its weinc.app address is also free. A paid WeInc plan comes in for two things that the plugin's listing names: using your own domain and removing the WeInc badge.